**Q: Two tricky ones for the Small Business plugin's inbox triage: a thread that's mostly a receipt but includes a question, and a newsletter written by a friend of mine. Where does each go?**

The triage rules for the inbox-manager skill in Anthropic's Small Business plugin address both. In the mixed thread, the question wins, because mail is bucketed by what the owner has to do and not by what the email mostly is. So the receipt does not pull that thread into "Handled," the bucket for routine mail such as receipts and newsletters. The newsletter does stay in "Handled," even when it comes from a real person the owner knows, since the relationship does not make it actionable.